**Matcher and failure handling for a blocking `PreSkillShellCommand` hook**

A `PreSkillShellCommand` hook in Claude Code (v2.1.332 or later) runs before an injected command, a shell command that executes while a skill loads. When the hook has to block commands, set its matcher to `Bash|PowerShell`, which covers both tools that run injected commands. Also set `onFailure: "block"` so that the command does not run when the hook fails or times out.

```json
{
  "matcher": "Bash|PowerShell",
  "hooks": [
    { "type": "command", "command": "${CLAUDE_PROJECT_DIR}/.claude/hooks/block-rm.sh", "args": [], "onFailure": "block" }
  ]
}
```